**I'm new to Claude Managed Agents. In a tool reference for a `web_fetch` URL filter, I assume the tool name is matched without regard to capitalization. Is that right?**

No. In the Claude Managed Agents beta API, the `name` field of a `BetaManagedAgentsWebFetchURLSourceToolReference` is compared exactly, so upper and lower case letters count as different. That object is the entry that names one tool in an "only" or "except" list. A reference written as "Web_Search" therefore does not match a tool called "web_search". The field also has length bounds: at least 1 character and at most 128, so an empty string falls outside the allowed range. A correctly cased reference looks like this:

```json
{"type": "tool_reference", "name": "web_search"}
```